Cowork calls for supervision from the person using it: users should monitor Claude for suspicious actions. Anthropic has put safety measures into Cowork, including model training and content classifiers, yet the risk of prompt injection attacks stays non-zero. In such an attack, instructions embedded in content that Claude reads attempt to change what it does. The advice covers members of Team and Enterprise organizations that still see Chat and Cowork as separate options, and it sits alongside reporting suspicious behavior immediately.